**Reading the total size of a prompt**

To learn how many tokens your messages, system prompt and tool definitions add up to together, send them to the Claude API's beta token counting endpoint at `POST /v1/messages/count_tokens`. No Message gets created. The single combined figure comes back as a number, so a value such as 2095 covers all three parts rather than the messages alone. That number sits in the `input_tokens` field of the response, whose type is `BetaMessageTokensCount`.